**Twice the sources, about a third more cost**

Roughly a third more per run, not double, is what doubling the number of sources (Slack channels and GitHub repositories) cost in tests by the authors of Anthropic's daily-brief quickstart for Claude Managed Agents. The finding dates from before Claude Sonnet 5.5 became the quickstart's default model. Anyone who wants a cheaper run at the expense of depth, or more depth at a higher price, can pick another model through the `model:` field in `agents/daily-brief/agent.md`.